# Worked example: an unattended Claude Code session over SSH

A developer connects over SSH to a headless machine running Claude Code 2.1.193, Anthropic's agentic coding tool, and plans to leave a long session unattended. Several changes from versions 2.1.186 to 2.1.193 shape the setup.

First, an MCP server needs authentication. The developer skips the interactive `/mcp` menu and uses the CLI command added in 2.1.186:

```bash
claude mcp login <name>
```

That release also supplied `claude mcp logout <name>` and `--no-browser` stdin redirect support for completing the sign-in over SSH. Because the environment is headless, Claude Code goes straight to the paste-the-URL prompt without a browser popup, as it has since 2.1.191. If the network drops briefly, OAuth discovery and token requests retry once, and capability discovery (`tools/list`, `prompts/list`, `resources/list`) retries with short backoff.

Next come retries. Setting `CLAUDE_CODE_MAX_RETRIES` above 15 does not help on this version, because 2.1.186 capped it at 15. The changelog's advice for unattended sessions is to use `CLAUDE_CODE_RETRY_WATCHDOG` instead, so the developer chooses that variable.

The session will also leave shell commands in the background. Version 2.1.193 reaps idle background shell commands automatically under memory pressure. The developer wants them left alone and sets:

```bash
CLAUDE_CODE_DISABLE_BG_SHELL_PRESSURE_REAP=1
```

One improvement needs no configuration. According to the changelog, 2.1.191 reduced CPU usage during streaming responses by about 37% by coalescing text updates to 100ms.